**Q: Let me check my reading of the Zoom plugin's S2S OAuth with Redis example: one token serves every request, and it gets wiped when the app stops. Correct?**

Yes on both counts. The Server-to-Server OAuth with Redis example in the partner-built Zoom plugin (anthropics/knowledge-work-plugins) lists two matching benefits: a single token for all requests, which gives account-wide access, and a graceful shutdown that clears the cached token on exit. The shutdown logic is in `index.js` and runs on `SIGTERM` and `SIGINT`:

```javascript
const cleanup = async () => {
  console.log('Shutting down gracefully...');
  await redis.del('access_token'); // Clear cached token
  server.close(() => {
    redis.quit(() => process.exit());
  });
};

process.on('SIGTERM', cleanup);
process.on('SIGINT', cleanup);
```

The one shared token is stored under the Redis key `access_token`, which is the key that `cleanup` deletes.